**How to sponsor an MCP Standards Track SEP through the conformance gate**

These steps follow SEP-2484, a Process proposal for the Model Context Protocol (MCP) created 2026-03-27. It has Final status and is preserved as a historical record of the accepted design. The sponsor is the person who shepherds a SEP through review. SEP-1850 already made the sponsor responsible for tracking reference implementation progress before marking a SEP `Final`, and SEP-2484 adds conformance duties for Standards Track SEPs that introduce or modify observable protocol behavior.

1. **Check for an exemption.** If none of the SEP's requirements are protocol-observable (they all govern client rendering, implementation internals or similar), the SEP is exempt and needs no scenario. Confirm that the exemption is documented in the SEP.
2. **Make sure a scenario gets written.** Ensuring that it exists is your responsibility. Scenarios are authored in TypeScript, and newcomers should begin with the conformance repository's CONTRIBUTING guide. The SEP author is often the best choice, since writing the test exposes ambiguous normative wording while it is still cheaper to fix than it would be after `Final`.
3. **Verify the traceability file.** This file maps each normative requirement to a check or a documented exclusion. You confirm that it is complete, and you decide what counts as a normative requirement.
4. **Leave the test code to the repository.** Scenario code is handled by the conformance repository's normal PR review, not by the sponsor.
5. **Escalate a non-technical block.** When a scenario PR is blocked on non-technical grounds, you can take it to Core Maintainers for a ruling, the same path used for fundamental test disputes.
6. **Confirm the merge.** Before marking the SEP `Final`, confirm that a scenario tagged with the SEP number is merged with a complete traceability file.